A graduate student running a reading group on agent design wants to pair something to read with something to run. The topic is when a specialist helper agent should stop being separate and become part of the main agent.

Anthropic has a matching pair. The article on claude.com is titled "Building agents: When to fold subagents into your main agent loop", and it is at https://claude.com/resources/articles/building-agents-when-to-fold-subagents-into-your-main-agent-loop. Its companion is the single agent loop kit, in the GitHub repository `anthropics/single-agent-loop-kit`.

That kit is a starter kit for moving a router or orchestrator with specialist subagents toward one agent loop that loads skills and tools on demand. The group can read the article first and then open the kit's runnable support example. The student should mention that the kit is a reference implementation, not maintained and closed to contributions.